A publishing house has bought provisioned throughput on Amazon Bedrock, and its administrator, Colette, wants editors to use it. The only identifier she has is a long ARN, and she doubts that editors could tell one such string from another in a menu. She has drafted a cheat sheet mapping ARNs to names.

The cheat sheet can be dropped. In Claude Desktop on 3P with Amazon Bedrock, the model list key `inferenceModels` accepts provisioned-throughput ARNs and application-inference-profile ARNs, in addition to inference-profile IDs such as `us.anthropic.claude-sonnet-5`. Pairing an ARN with a `labelOverride` makes the model picker show a readable name instead of the raw ARN. Colette adds the ARN to the list and gives it a label such as "Editorial Sonnet". She also sets `behavesAs` to the Claude model behind the ARN.